**Resume** returns a paused agent to work on a self-hosted Claude Managed Agents server, but it doesn't exempt the agent from later risk detection checks. If the agent still meets the rule for pausing agents automatically, the next check can pause it again. An agent that risk detection or an administrator paused can be resumed only by an administrator.